Declaring `code_execution` in a Claude API request gives Claude a secure, sandboxed container in which to run code. The entry goes in the `tools` array and needs no schema, only a `type` and a `name`. In the Python SDK it looks like this:

```python
response = client.messages.create(
    model="claude-opus-5-6",
    max_tokens=16000,
    messages=messages,
    tools=[{"type": "code_execution_20260120", "name": "code_execution"}],
)
```

Once that entry is present, Claude handles the rest.